**Add a statement or swap one? Editing a CMEK policy for workspace limits**

Introducing a workspace restriction to an Anthropic customer-managed encryption key (CMEK) in AWS KMS is done by substitution. The existing policy statement comes out, and a version listing the compartment ID of every workspace that uses the key goes in. Keys already protecting data require a further statement on top of that swap. The statement to look for is identified by the `Sid` value `AllowAnthropicCMEKCrypto`.